Unversioned Qt5 symlinks, in a Zoom Video SDK setup on Linux, are symbolic links such as `libQt5Core.so -> libQt5Core.so.5` that point a name without the `.5` suffix at the versioned library. The Zoom plugin's Qt5 dependencies guide (knowledge-work-plugins repository) creates them inside `lib/zoom_video_sdk` with a loop and checks the outcome with `ls -la`. Running the same loop is also its fix when the symlinks are missing.

```bash
cd lib/zoom_video_sdk
for lib in libQt5*.so.5; do ln -sf $lib ${lib%.5}; done
ls -la libQt5*.so
```